**How do I pull down the actual content of a particular skill version from the Claude API, and what format does it come in?**

Use the Download Skill Version Content endpoint of the Claude API's beta Skills API. It is a GET request to the version's path with `/content` added at the end, and it downloads that skill version's content as a zip archive.

```
GET /v1/skills/{skill_id}/versions/{version}/content
```

The path takes two values: `{skill_id}` for the skill and `{version}` for the version whose content you want. Without the `/content` segment, the same GET request goes to a separate endpoint, Get Skill Version, at `/v1/skills/{skill_id}/versions/{version}`.